# Five misconceptions about thinking on Claude Opus 5.6

Thinking is on for every Messages API request to Claude Opus 5.6, and its `thinking` blocks are empty by default. Several wrong conclusions follow easily from that.

**"An empty block cost nothing."** The tokens behind it are billed as output tokens, and they count toward `max_tokens` whether or not their text is returned. The way to spend fewer is a lower effort level, set in `output_config`.

**"Empty blocks can be stripped before the next turn."** When you return tool results, echo the assistant message just as it arrived, empty blocks included. Claude Opus 5.6 responds with a 400 error to thinking blocks that were edited, reordered or partly dropped.

**"I can get the reasoning by asking for a `<thinking>` section."** A prompt that requests written-out reasoning can be refused by Claude Opus 5.6. Prompts authored for thinking disabled need a review, and those standing in for thinking need an update.

**"A summary is a transcript."** Setting `display` to `"summarized"`, or to `"updates"` (beta, with the `thinking-display-updates-2026-08-18` header), puts summaries in the blocks, and these differ from the model's original wording. They are meant for display only: render every `text` block and every non-empty `thinking` block in the order received. Prompting for progress updates is also possible.

**"My old budget converts to an effort level."** Claude Opus 5.6 rejects `budget_tokens`, the thinking allowance used on models such as Claude Opus 4.6. Choose its replacement by testing instead of by translating the number. Start from `medium`, then try several of the five levels (`low`, `medium`, `high`, `xhigh`, `max`) on your own tasks.